Before its agent stopped, a catering company's menu-costing tool showed room to spare. The developer had built the "remaining budget" figure by adding up the cost of each thread in the multiagent session, and the total came out lower than the cap when the pause arrived.

Claude Managed Agents (beta) enforces a budget against the session's own `list_cost`, its total consumption at public list rates. The sum of the threads is never what gets checked. A thread retrieval response does include `list_cost` and `active_seconds` in that thread's `usage`, but those per-thread costs leave out the session's running-time cost, and each one is rounded on its own. They therefore don't add up exactly to the session figure.

The fix is to compute the remainder from the session's `usage.list_cost` and keep thread figures for showing which part of the menu work cost the most.